Can an agent's first memories be built purely from its old transcripts? In Claude Managed Agents they can, with one preparatory step. Because a dream (the memory-curation job, in research preview on the Claude API) always works from a pre-existing store, the developer makes a blank store ahead of time. That empty store is then supplied as the dream's `memory_store` input, and Claude mines the listed sessions for content to put in the output.